**How often Claude Desktop goes back to a bootstrap server**

Every 10 minutes by default, Claude Desktop makes a background conditional request to the organization's bootstrap server (the HTTPS endpoint that returns each user's configuration), and the server only has to answer `304` when nothing has changed. The interval can be anywhere from 2 to 30 minutes and is set with `configRecheckIntervalMinutes`. Separately, the fetched response stays in an in-memory cache for 1 hour unless the server specifies another expiry, which it does through `expiresAt` in its response.